Rosa, a computer science student, has just added Elixir language support to Claude Code for a course project. She opens her project and hesitates, unsure whether she has to run a command or switch something on each session before it starts helping.

She does not need to trigger it. Once installed, the Elixir LS plugin activates automatically when the user works with Elixir files. The ElixirLS language server, the program that analyzes the code, runs in the background. According to the plugin's Claude marketplace listing, this gives Claude deeper insight into code structure, types and potential issues. Rosa's part is to have the prerequisites, Elixir and Erlang, installed along with ElixirLS, and then to work with her `.ex`, `.exs` or `.heex` files and prompt Claude Code as usual.